`GetUserClips` and `GetClipById` are two operations under the Clips tag of the Zoom Clips API, as listed in the Clips reference of the partner-built Zoom plugin for Claude. `GetUserClips` lists all clips, and `GetClipById` gets one clip, named by the `{clipId}` placeholder in its path. Both use the GET method:

```
GET /clips            # GetUserClips
GET /clips/{clipId}   # GetClipById
```